**Our harness is strict and won't run a call with a misspelled parameter. Right now it aborts the whole Claude Sonnet 5.5 session. Any gentler option that stays strict?**

Reject the call, but keep the session alive. Claude Sonnet 5.5 occasionally passes a known parameter under a slightly different name, or calls a declared tool with the wrong letter case. In place of aborting, reply with a `tool_result` that has `is_error: true` and spells out the exact name you expected. For a tool declared as `Bash` and called as `bash`, the message could read:

```text
Unknown tool "bash". The expected name is "Bash".
```

Claude Sonnet 5.5 usually corrects the call on its next turn, though not always, so keep validating the retry.